**What Claude is told to do after a failed check**

Read the error message carefully, fix the problem, then rerun the validator. An Agent Skill on Claude Platform that includes code can give Claude those three instructions for the case where a validation script reports a failure. The Skill schedules the script right after each edit ("Validate immediately") and blocks later steps with the line "Only proceed when validation passes". Errors surface early as a result. This arrangement of immediate check, repair and gate is a script-based validation loop.